**Isn't a deleted chat just gone, however it was deleted?**

*A colleague says some deleted chats still appear in Compliance API results. That sounds wrong to me.*

Your colleague is right, since the outcome depends on how the chat was deleted. When a user deletes a chat in claude.ai, the Compliance API keeps listing it: `deleted_at` is populated, `name` is empty, and its messages are returned without their content. A hard-deleted chat is different and cannot be retrieved. Hard deletion happens through the Compliance API itself, or after your organization's retention window expires. Apart from deletions, a Claude Enterprise organization's chat, file and project content is retained for as long as its retention policy allows.